Numeric values for the new Zoom RTMS message types were not published in the March 2026 changelog, and the Zoom Plugin for Claude says to consult the protocol definitions before hard-coding any of them. With that caveat, its signaling-socket samples use event types 8 and 9 for `PARTICIPANT_VIDEO_ON` and `PARTICIPANT_VIDEO_OFF`, subscribed through `msg_type` 5, EVENT_SUBSCRIPTION. Selecting a participant's video uses 28, with `user_id`, `subscribe: true` and `timestamp`, which is `VIDEO_SUBSCRIPTION_REQ`:

```javascript
signalingWs.send(JSON.stringify({
  msg_type: 28, // VIDEO_SUBSCRIPTION_REQ
  user_id: selectedUserId,
  subscribe: true,
  timestamp: Date.now()
}));
```